To make an Agent Skill's name describe clearly what activity the Skill performs, an author can start it with an -ing verb: `testing-code` for a Skill that tests code, `managing-databases` for one that manages databases, `writing-documentation` for one that writes docs. `analyzing-spreadsheets` and `processing-pdfs` follow the same shape. This suggested pattern is called gerund form. All of these examples join their words with hyphens and avoid capitals, because the Skill's `name` field is restricted to lowercase letters, numbers and hyphens.